A commercial manager picks up a colleague's half-finished quote. The conversation sounds upbeat about the job, but he cannot tell whether anyone actually ruled on bidding it.

The quote-build skill in Claude for Manufacturing tells Claude to check two fields on the intake form, `bid_decision_state` and each line's `line_bid_decision`, and never to infer the decision from context.

A value of `declined` blocks the inquiry, or that one line, which is listed as not quoted by the estimator's decision. Reopening it is a new decision.

A value of `draft`, or a set `bid_decision_reset`, means no ruling covers it. Claude quotes only if told to in the run, and records on the quote that it proceeded on an unconfirmed recommendation. The upbeat tone of the conversation changes none of this, because only the fields count as the decision.